**Q: I'm about to try the brief-drafting skill in Anthropic's claude-for-legal repo, and one of my arguments is honestly shaky. What is it supposed to do with a point like that?**

The brief-section-drafter skill, part of the litigation-legal plugin, tells Claude to flag a weak argument instead of presenting it as solid. An argument counts as weak when the authority cuts the other way, the facts don't support it, or the inference is a stretch. The flag gives you three options: press the point with a suggested framing, concede and pivot to a stronger point, or drop it. The skill's wording is:

> "This point is weak — [authority] cuts the other way. Consider whether to press it (here's how you'd frame it), concede and pivot to [stronger point], or drop it. `[review — strategic call]`."